**Finding out what kind of error a Managed Agents call returned**

When a call to a Claude Managed Agents endpoint (beta) fails, the response gives a status code and a JSON body to inspect. The top-level `type` says only `"error"`, so the category is found one level down, where values such as `invalid_request_error` appear. That nested field is `error.type`. The layout is the standard Anthropic API error format, with no separate scheme for Managed Agents:

```json
{"type": "error", "error": {"type": "invalid_request_error", "message": "..."}, "request_id": "req_..."}
```